Threshold and on-demand compaction differ in who waits. Compaction on the Claude API replaces older turns with a summary that the model writes on the server. When a token threshold triggers it, the request that crosses the threshold writes the summary first and is delayed by that work. The on-demand form, where it is offered, is a separate request sent in the background while there is still room. It returns the summary, and no turn of the conversation waits for it.